**Finding old and non-expiring API keys**

Two checks catch keys worth reviewing in a Claude Console organization: age, computed from `key.created_at` (90 days is the threshold in the Claude Cookbook example), and a missing expiry, which shows as `key.expires_at is None`. A report can identify each key by `name` and `partial_key_hint`, and locate it through `scope`, which carries `workspace_id` when its `type` is `"workspace"`. The data comes from the Admin API's `client.beta.organization.api_keys.list()` in the Anthropic Python SDK, 1.1.0 or later, called with an admin credential.

```python
for key in client.beta.organization.api_keys.list(status="active", limit=1000):
    if key.scope.type == "workspace":
        where = key.scope.workspace_id
    else:
        where = "(organization)"
    if key.expires_at is None:
        print(key.name, where, key.partial_key_hint or "-", "no-expiry")
```